**Multi-tenant servers and missing checks**

Suppose an authorization server serves several tenants, or the MCP server behind it does, or it has no way to perform a required check such as matching `agent_id`. The first step is for the operator of the self-hosted Claude Managed Agents deployment to consult their Anthropic account team. Such a server should leave workload authorization grants, the deployment's signed JWTs, unaccepted. Only Keycloak has a dedicated setup that makes up for the checks it lacks.